A fourth tunnel client puts an MCP tunnel in Claude Enterprise over its maximum, and one client can then be refused. The count covers pods and hosts on every install. A certificate option change makes this easy to hit, because a second install with the new option runs beside the first and adds to the total. On Helm, the setting that you size to hold the total at three or fewer is `gateway.replicaCount`.